Where does the string that starts with `sk-ant-` come from? A genealogy hobbyist who wants Claude to tidy up transcribed parish records has seen the placeholder in sample code but has no account and no value to put there.

The string is a Developer API key, the secret that lets code call the Claude API, and it is made in the Claude Console:

1. Go to `https://platform.claude.com/` and sign in, or create an account.
2. Open the API keys page at `platform.claude.com/keys/api-keys`.
3. Click **Create key**. If the dialog starts by offering other ways to connect, click **Somewhere else**.
4. Name the key and choose its settings: **Expires**, **Linked account** and **Scope**.

The user's role has to allow key creation. The Console reveals the full key only once, so the hobbyist copies it right away and stores it safely.